A quality manager wants to know how closely an automated reviewer can match her human checkers, and who could take the dull first pass on overdue work. ABC Legal, a U.S.-based legal document delivery company, runs two operations agents in its Claude Managed Agents fleet that bear on this. A review agent called Charvis checks completed service jobs and, according to Anthropic's customer story of August 17, 2026, agreed with the compliance team about 98% of the time. The Service-Overdue-Nudger works the tier-1 layer of ABC Legal's operational backlogs, meaning the repetitive first pass that a person would otherwise do. It drafts tiered daily outreach messages for human approval.